Day-to-day work between engineers and Claude can reshape how a company builds software, by the account of one Anthropic customer. Asked about the firm's internal Claude footprint, Justin Spratt explained: "Our development lifecycle is now spec-driven rather than waterfall, and that shift has come directly from how our engineers work with Claude day to day." Spratt was speaking for Quantium, the Australia-headquartered AI and data analytics company where he is Executive, AI Partnerships.